**I assumed that if none of our Claude Tag bundles mention a host, sessions behind our self-hosted Agent Proxy can't get to it. But a Claude Code session just loaded `code.claude.com`. Is something broken?**

Nothing is broken; the assumption is the problem. Sessions behind a self-hosted Agent Proxy reach some hosts without any bundle, so omitting a host doesn't always block it. Depending on your organization and the kind of session, the Anthropic hosts allowed by default include `code.claude.com`, the Artifact host `*.frame.claudeusercontent.com`, and `GET` and `HEAD` requests over HTTPS to `claude.com/docs`, `claude.com/blog`, and `claude.com/resources/articles`.

To block one of these, add it to a bundle as a blocked domain, which overrides the default in sessions that the bundle applies to. A request hook blocks them in sessions with or without a bundle. Keep runners under the runner egress rule as well.